# How to grow a Claude Code plugin from minimal to full-featured

These steps combine two layouts and the maintenance practices from the plugin-structure skill, found in the plugin-dev plugin of Anthropic's claude-plugins-official repository.

**1. Start with the minimal pattern.** It is one command with no dependencies, in two files. The manifest, `.claude-plugin/plugin.json`, contains only the `name` field:

```json
{
  "name": "plugin-name"
}
```

The second file is the command, which the skill's example places at `commands/hello.md`.

**2. Add components that the plugin uses.** The full-featured pattern keeps the same manifest location and includes every component type. User-facing commands stay in `commands/`. Specialized subagents go in `agents/`, and auto-activating skills go in `skills/`. Event handlers live in `hooks/`, which contains `hooks.json` and its own `scripts/` folder. External integrations are defined in `.mcp.json`, and shared utilities sit in a `scripts/` directory at the plugin root.

**3. Test after each change.** The skill asks maintainers to verify that all components work once changes are made.

**4. Update the version for each release.** The value lives in `plugin.json`:

```json
{
  "name": "plugin-name",
  "version": "1.0.0"
}
```

**5. Retire old components gracefully.** If `hello.md` is due to be dropped, mark it clearly as deprecated before removing it.

**6. Document breaking changes.** Note the changes that affect existing users.